# Trace context between a Go application and the Claude API

An OpenTelemetry trace is a tree of spans, each describing one operation. When a Go application calls the Claude API, spans can come from three places: the application, the Anthropic Go SDK, and the API. They form one tree when the SDK is called from inside an application span. The application span is then the outer layer, the SDK span sits within it, and the API span sits within the SDK span.

Joining the API span to that tree depends on trace context travelling in the HTTP request headers. How it gets there differs by client.

With the Anthropic Go SDK, the header is `traceparent`, and the SDK sends it only if a propagator is registered. OpenTelemetry for Go leaves the propagator unset by default, so the application sets it and then calls the SDK with the context of its own span:

```go
otel.SetTextMapPropagator(propagation.TraceContext{})

ctx, span := otel.Tracer("my-service").Start(ctx, "summarize_issues")
defer span.End()

message, err := client.Messages.New(ctx, params)
```

An application that registers a tracer provider but skips the propagator sends no `traceparent`, which leaves API spans unable to join the trace.

Without the SDK, whether the request is raw HTTP or comes from some other client, the application writes the headers directly. One line copies the active span's trace context from `ctx` into the headers of the request `req`:

```go
propagation.TraceContext{}.Inject(ctx, propagation.HeaderCarrier(req.Header))
```

Both paths use the package `go.opentelemetry.io/otel/propagation`.